A small team maintains a recipe-planning service and is about to move its Anthropic Python SDK dependency from 0.x to 1.x. They have an upgrade checklist saved in their wiki, and one of its steps contradicts what the SDK's GitHub repository says.

The repository guide wins. Anthropic's SDK major-version upgrade guides are the authoritative change lists for upgrading the SDK package itself across a major version. When another upgrade document disagrees with the guide in the SDK repository, the repository version is the one to follow.

For the Python move from 0.x to 1.x, that guide is at `https://github.com/anthropics/anthropic-sdk-python/blob/main/MIGRATION.md`. The team should compare each checklist step against it, correct the step that conflicts, and then carry out the package upgrade using the repository's instructions.